The competitive-brief skill in Anthropic's product-management plugin lists seven places to look when identifying market trends. Industry analyst reports from Gartner, Forrester and IDC give market sizing and trends. Venture capital investment themes show where investors see opportunity. Conference themes show what industry events focus on. Technology shifts include new platforms, APIs or capabilities. Regulatory changes create requirements or opportunities. Customer behavior changes include expectations such as mobile-first, AI-assisted or privacy-conscious products. Talent movement shows where top people are going and which skills are in demand.